**Including the Linear plugin in Claude Tag**

The Linear plugin lets Claude know how to call Linear's API, and Claude Tag has two ways to add it. The connect form for the Linear connector may offer a box to include the plugin; when it does, leave that box selected. When the form makes no such offer, the admin adds the Linear plugin on Claude Tag's **Skills and plugins** tab.